Someone running several Claude Code sessions can tell them apart by looking at the prompt bar, which gained two visual markers on March 13, 2026, in version 2.1.75. One marker was the session name, which began appearing on the bar once the `/rename` command had been used. The other was a prompt-bar color chosen for that session, set by any user through the new `/color` command.